To tag its logs, a parking-garage app's backend cuts every incoming agent event name at the dot and files it under the first half. The developer plans to run the same tagger, with the same list of expected names, on everything the platform sends.

For persisted events in Claude Managed Agents (beta), the cut is sound. Their type strings follow `{domain}.{action}`, so `agent.tool_use` has the domain `agent` and the action `tool_use`.

Two limits apply. Event deltas, which exist only on the stream, are the exception to this naming convention and need their own handling. Webhook event types are a separate list, and some names differ from the stream's: the stream sends `session.status_idle`, while the webhook name is `session.status_idled`. A list of expected names copied from the stream would miss that webhook, so each webhook name has to be checked individually.